**Do I have to look up new identifiers for my users when I move a per-person filter to the Usage and Cost Analytics API?**

No lookup is needed. The tagged `user_...` IDs that you passed to the legacy Claude Enterprise usage and cost reports stay valid, and only the parameter name changes. The legacy filter `user_ids[]` becomes `actor_ids[]` in the Usage and Cost Analytics API (beta), where an actor is the identity that made a request:

```text
Legacy Claude Enterprise reports:  user_ids[]=user_...
Usage and Cost Analytics API:      actor_ids[]=user_...
```

This is the one filter name that doesn't carry over from those reports to `/analytics/usage` and `/analytics/cost`.